**Is Claude's vision just for describing photos, or could it handle the bar charts and filled-out forms our back office deals with? Any worked guidance?**

Interpreting charts and extracting content from forms are both tasks Claude's vision is used for, and vision is available on every Claude model. The cookbook's multimodal recipe gathers tips and best-practice techniques for such work: https://platform.claude.com/cookbook/multimodal-getting-started-with-vision

For request syntax, the Messages API reference includes example calls involving images: https://platform.claude.com/docs/en/api/messages/create

Input quality matters for back-office scans. Send clear images in which important text is legible and not too small, and remember that an oversized image may be resized, which can make text harder to read. Review and verify the extracted values, particularly for high-stakes uses, and keep human oversight on anything requiring perfect precision.